**Batch processing as the answer to slow, thinking-heavy work**

Batch processing is where a Claude API request belongs when it involves more than about 32,000 tokens of thinking. Any thinking makes a response take longer, and beyond roughly that size a request can run into timeouts and connection limits. The figure is approximate and refers to thinking tokens, so it serves as a planning guide for deciding which jobs go to batches.